Hannah, a junior engineer at a logistics firm, was handed a ticket to read and adjust the rules attached to the company's automated phone answering. The Zoom Phone endpoints speak of both a policy and a policy subsetting, and she cannot tell how many OAuth permissions that adds up to.

The Zoom plugin for Claude (anthropics/knowledge-work-plugins) answers in its granular scopes reference. All of these endpoints use one resource, `auto_receptionist_policy`, always ending in `:admin` or `:master`. Getting an auto receptionist policy uses `phone:read:auto_receptionist_policy`. Adding a policy subsetting uses `phone:write:auto_receptionist_policy`, and deleting one uses `phone:delete:auto_receptionist_policy`.

Updates share a scope: "Update an auto receptionist policy" and "Update a policy subsetting" both list `phone:update:auto_receptionist_policy`. Five endpoints thus come down to four actions, written in full as, for example, `phone:update:auto_receptionist_policy:admin`.